At a media agency, an engineer reads ad copy with one script and has interns transcribe the small print in banner images. The content moderation pipeline in the Claude Cookbook guide "Content policy enforcement with Claude" covers text, targeting metadata and image together in one Claude call, through its Python function `extract_fields`:

```python
submission = {
    "headline": "Get up to $1,500 in bonus bets",
    "body": "New BetPeak members get up to $1,500 in bonus bets on signup. 21+.",
    "brand": "BetPeak",
    "targeting": {"min_age": 21, "geo": "US-NJ"},
}
fields = extract_fields(submission, schema, active.get("derived_fields", {}), image_path=img_path)
```

`active` is the ruleset in use, and its derived fields are the model-judged ones. For this synthetic sportsbook ad from a fictional brand, the typed result included `ad_category: "gambling"`, `age_gate_shown: 21` and `disclaimer_text: "Gamble Responsibly."`.